**Does each worker need the server API key?**

*Provisioning machines to run workers for self-hosted Claude Managed Agents. I was going to copy over the same `ANTHROPIC_API_KEY` that my client code uses.*

Don't copy it. Keep the server API key off every machine that runs workers. A worker's settings are the three variables that `cma-server-admin bootstrap` prints when it creates the environment:

```text
export ANTHROPIC_BASE_URL='http://127.0.0.1:8400'
export ANTHROPIC_ENVIRONMENT_ID='env_...'
export ANTHROPIC_ENVIRONMENT_KEY='sk-ant-oat01-...'
```

They give the server's address, the environment's ID, and the environment key. Run the workers in a container or VM that holds nothing you need to protect.

Production adds one restriction. When each session gets its own container, don't pass `ANTHROPIC_ENVIRONMENT_KEY` into it, because the server accepts that key for every session in the environment. Pass the work item's secret, which is valid for that one session only.